**Claude Docs sharing on Free, Pro, Max and Ultra plans**

Claude Docs on the Free, Pro, Max, and Ultra plans supports sharing a doc with anyone who has the link. Email invitations are a second option, offered on three of those four plans: Pro, Max, and Ultra. Free plans can't send invitations. The two methods differ in what the recipient gets, as people who use the link can only view the doc, while people you invite sign in to Claude to open it.